The staff engineer of a mobile banking team skims every pull request and asks himself whether it touches sign-in. File paths don't settle it, and neither does the number of changed lines. He wants the question asked automatically, but he won't adopt anything that he can't check first.

A custom classifier in Claude Approvals fits. Claude Approvals is in public beta for organizations on Team and Enterprise plans, and its rules decide who has to approve a pull request. Classifiers cover what paths and pull request facts can't express. With a custom one, he writes a question about a pull request and a Claude model answers it, so a rule can depend on the answer.

Before he merges the classifier, he can test it on past pull requests and check its answers. Each run that calls a model is billed to the organization's usage credits.